**First week with async tools. Is it fair to say any failure leaves the agent's scripts alone until I step in?**

That holds for most failures, but one group behaves differently. In Claude Managed Agents (beta) with async tools, a turn can stop for reasons such as a refusal, a `billing_error`, or the tool use limit. After most stops the scripts stay open and continue with no time limit, and you end them by interrupting the agent. At the budget, the server ends some scripts itself.

The other group of errors aren't stops at all. A `session.error` event that ends the turn because of a safety check by Anthropic is one example. At these errors, the server ends the thread's scripts and closes their calls by writing results with `is_error` set to `true`.